A solutions consultant takes calls from clients who all ask how their software should log in to Zoom, and she wants a short routine for answering. The `zoom-oauth` skill of the Zoom plugin for Claude (anthropics/knowledge-work-plugins) contains a decision tree with at most two questions.

The first is "What are you building?", and it has three answers. Backend automation on your own account leads to the Account flow, Server-to-Server (S2S) OAuth. A chatbot only, in Team Chat, leads to the Client flow. An app for other users or accounts leads to the second question: "Does device have a browser?" A no means the Device Flow, and a yes means the User flow, with an authorization code.

A client with a nightly internal job is settled after one question, while one shipping a smart TV app needs both.